**Q: I assumed MVB Bank bought an off-the-shelf automation product that happens to use Claude. Is that right?**

No. MVB Bank built its AI automation in-house. Anthropic's case study on the bank acknowledges that third-party tools could have automated the work, but it gives two drawbacks. Such tools would force MVB's business lines to adapt to the tool, and they would add another vendor for a regulated bank to govern. Building internally answered both concerns. MVB could shape each solution around its own workflows, and it could keep governance under its direct control. The results are the bank's "digital workers," reusable automations for routine manual work, most of which MVB built on Claude.